An online course platform generates quizzes from lecture transcripts. For two-hour lectures, the import job occasionally fails on JSON that ends in the middle of question 14. The developer had removed all error handling, reasoning that a schema was attached to every request.

Structured outputs on the Claude API make a response follow the schema in `output_config.format`, but a response can still end early. A refusal can end it, and so can reaching the token limit that `max_tokens` sets. What arrives in those cases may not be a complete JSON document.

Responses carry a stop reason that says why generation ended, and the job should check it before parsing. On a token-limit stop, it can retry with a higher `max_tokens` or ask for fewer questions. A refusal needs its own handling path. When streaming, the stop reason is in the `message_delta` event.